**`claude plugin eval`**

`claude plugin eval` is a Claude Code command that measures whether a plugin's skills improve Claude's output. A skill is a `SKILL.md` file that Claude loads based on its `description`, and a plugin is the folder that packages skills with connectors, commands and agents. You write eval cases first and then run the command:

```bash
claude plugin eval
```

It grades the results and compares them against a run without the plugin. Merely loading the plugin shows only that its parts appear.